**Adding a host to `allowed_hosts` has two effects**

`allowed_hosts` is the host list of a Claude Managed Agents cloud environment with `limited` networking. Since October 7, 2026, adding an entry is how you let `web_search` and `web_fetch` reach a host. The same entry also opens that host to the sandbox, so weigh both effects together. The settings `allow_package_managers` and `allow_mcp_servers` are no substitute, since they contribute no hosts for these two tools.